Because the renderer lays out term–meaning pairs on its own, Claude is told not to hand-type a pipe-character table into a `text` field when adding a glossary to a social studies worksheet; the glossary comes in through `from_shared: vocabulary`. Below the vocabulary, students are offered a pair of sentence supports: "This source shows ___ because ___. This matters because ___." and "My strategy was ______ because ______." Both conventions belong to the student worksheet template of the `k12-lesson-differentiation` skill in Anthropic's k12-teacher-skills repository.